The dcf-model skill in Anthropic's financial-services repository explains how formula row references go wrong in a discounted cash flow (DCF) model. Formulas are written first, headers are inserted afterwards, the row references shift, and formulas end up pointing to the wrong cells, producing #REF! errors. Its example comes from the free cash flow (FCF) section:

```
D&A:  =E29*$E$34    // Should be $E$21, but referencing wrong row
CapEx: =E29*$E$41   // Should be $E$22, but row shifted
```

The skill's fix is to lock the row layout first and write formulas only after that.